An on-call runbook for a ferry-timetable assistant has one blank row. The team's provisioning code attaches customer-owned storage to Claude workspaces through the Admin API, and when the bucket is refused in `transcripts_storage`, it retries without that field. Nobody has written down what to do if the retry fails as well.

In Enterprise Frontier Safeguards (beta), the error to document is `transcripts_storage_required`, which an attach request sent without `transcripts_storage` can return. The row should list two remedies. One is to use a bucket that can receive Transcripts and Safety Cases. The other is to contact the team's Anthropic account team.

The runbook can also record the successful case for contrast: when Anthropic accepts the request that lacks `transcripts_storage`, only `safeguards_storage` gets attached to the workspace.